**Organization Settings and Platform Settings in TRES Finance, compared**

The tres-settings-management skill, part of `tres-finance-plugin` (the TRES Finance plugin for Claude Code, kept in the anthropics/claude-plugins-community repository on GitHub), manages two kinds of configuration through the TRES MCP GraphQL API. They differ in scope, in content and in the calls used to discover their fields.

| | Organization Settings | Platform Settings |
|---|---|---|
| Scope | The entire org | One platform, such as Ethereum or Arbitrum, and optionally one wallet |
| Typical content | Cost basis calculation, enabled features, ERP behavior, pricing sources, commit scheduling | Commit strategy, sync date boundaries, balance diff, asset filtering |
| Listing readable fields | `introspect("OrganizationSettingsObjectType")` | `introspect("PlatformSettingsObjectType")` |
| Listing writable fields, with descriptions | `introspect("setOrganizationSettings")` | `introspect("setPlatformSettings")` |

At both levels, the name ending in `ObjectType` returns everything that can be read, while the name beginning with `set` returns everything that can be written, along with a description of each field.

Commits appear on both sides. When commits are scheduled is decided for the org as a whole, whereas the commit strategy is set platform by platform.

One rule covers the two levels equally: the skill tells Claude not to trust a hardcoded list of fields. The `introspect` tool of the TRES MCP reports fields and types dynamically, and Claude is instructed to use it first in two situations. One is when a user asks "what can I configure?" The other is when the exact name of a field, or the allowed values of an enum, has to be verified.